The roadmap for a spreadsheet add-on has a new onboarding item: let users identify themselves with the Claude account that they already have. All of the add-on's Claude traffic currently goes through Claude Models on Google Cloud (Anthropic managed), the Claude API run by Anthropic and reached through a Google Cloud project, so the developer looks for a way to register the app in the Anthropic organization that setup created.

The feature that he wants is signing in with Claude, which is in beta. Claude Models on Google Cloud (Anthropic managed) doesn't support it, so that organization is the wrong home for the app.

To support signing in with Claude, he creates the app in an organization on the first-party Claude API. He adds that organization to the plan as a prerequisite for the login work.